A training lead at a logistics firm notices that colleagues write careful, detailed briefs when they ask Claude to build a tool or a document, then accept whatever comes back. She wants evidence on whether this is common.

Anthropic's AI Fluency Index report, published February 23, 2026, measured this pattern. It compared 1,209 Claude.ai conversations that produced artifacts (code, documents, interactive tools and other outputs) with 8,621 that did not. Description and delegation behaviors, the ways people direct the work, rose in artifact conversations: clarifying the goal was up 14.7 percentage points and specifying a format was up 14.5. All three discernment behaviors, the ways people evaluate the result, fell: identifying missing context by 5.2 points, checking facts by 3.7 and questioning reasoning by 3.1. She can cite these figures, noting that they are correlational and come from one week in January 2026.